Later results from an async tool need a conversation that still contains the original call. On a Claude API message thread, repeating the request keeps the call, and so does sending all messages without `thread`. Starting over from hand-written text loses it. So when beta threshold compaction stops at the trigger with `content` set to `null` in the `compaction` block, first check whether any call is unfinished. A self-written summary is acceptable only when none is.